Context window overflow, degraded reasoning performance and coordination failures between agents are three symptoms that can appear in a multi-agent system run by a central orchestrator agent. Anthropic's guide "Building Effective AI Agents" traces them to one cause: the orchestrator's context can become more complex than a single agent is able to handle well. The guide names this problem, context management, as the key challenge for hierarchical systems.